# Troubleshooting: a memory store is missing from the Bedrock list

**Symptom.** You call the beta List Memory Stores (Amazon Bedrock) endpoint of the Claude API, `GET /anthropic/v1/memory_stores`, and a store that you expected isn't in the `data` array.

**Check whether the store is archived.** Archived stores are hidden unless you ask for them, since the boolean query parameter `include_archived` defaults to false. Repeat the request with `include_archived=true`.

**Check whether you read only the first page.** A page holds up to 20 stores when `limit` is omitted. You can raise `limit` as far as 100, and anything past that needs another request. If the response's `next_page` is not null, pass its value as the `page` query parameter to fetch the following page.

**Check whether later pages kept your filters.** The `page` cursor is opaque and does not remember filters. A first request with `include_archived=true` followed by a request with only `page` no longer asks for archived stores. Send every filter again on every request.

**Check the creator filter.** With `created_by_me=true`, the list contains only stores that the caller created, so a store made by someone else is excluded. The default is false, so removing the parameter lifts the restriction.

**Check the time window.** `created_at[gte]` keeps only stores created at or after the given date-time, and `created_at[lte]` keeps only those created at or before it. Both compare the creation time, so a store created before your `created_at[gte]` value is left out even if it changed recently.